An Amazon Bedrock application that uses a geography's prefix in its model ID cannot assume the same prefix works for Claude Opus 5.6, because the model might not take it. The list of accepted prefixes should be checked before switching. Using `global.anthropic.claude-opus-5-6` does not keep requests in one geography, since its `global` prefix lets AWS route them worldwide.